Which version of a GitHub repository does a Claude Managed Agents deployment check out for its sessions? The answer is a branch, identified by name, or a commit, identified by its full SHA, and the repository's default branch is the default. In Terraform these values appear as `branch.name` and `commit.sha`, nested under `resources.github_repository.checkout` in the `anthropic_beta_deployment` data source of the Anthropic Terraform provider.